Before a demo of an event-scheduling agent, a developer tries to bring up her Claude Managed Agents session in a browser, and the tab shows an error. She used `ant beta:sessions connect` with `--web`, which serves the Claude Console's session viewer locally (ant CLI version 1.32.0 or later).

The recovery has three steps, taken in order on the machine running the CLI:

1. Paste the printed URL into a browser's address bar within 2 minutes of it being printed. With no browser on that machine, go to step 3.
2. If that fails or the 2 minutes are up, press Ctrl+C, rerun with `--no-browser`, and paste the new URL.
3. If the new URL also fails, press Ctrl+C, rerun without `--web`, and use the terminal view.

Step 2 looks like this:

```bash
ant beta:sessions connect sesn_011CZkZAtmR3yMPDzynEDxu7 --web --no-browser
```